# The `REPL` tool in Claude Code's Code Mode

In Code Mode, an experimental Claude Code feature for Claude Opus 5.5, Sonnet 5.5, Haiku 5.5, Fable 5.2 and later models, Claude writes JavaScript that makes tool calls. The tool that runs this code is named `REPL`, and the name matters in configuration and in telemetry.

**Subagents.** When a subagent has a `tools` list, add `REPL` to that list so that the subagent uses Code Mode:

```yaml
tools: Read, Bash, REPL
```

**Reading the code.** The conversation shows the tool calls rather than the JavaScript. After a task with many calls, such as listing the Markdown links in a project that point to missing local files, `Ctrl+O` opens the transcript viewer, where expanding a **Code** row reveals the code. A second `Ctrl+O` returns to the conversation.

**OpenTelemetry events.** Using Code Mode with OpenTelemetry events on requires v2.1.329 or later. Calls made from the code are not reported under `REPL`. Each produces `tool_decision` and `tool_result` events under its usual tool name, such as `Bash`, with a `tool_use_id` beginning `repl_` or `toolu_cc_`. `REPL` has separate events of its own, and those carry neither prefix.

**Classifier verdicts.** In auto mode, the permission mode where a classifier reviews each piece of code before it runs, the verdict is recorded on `REPL`. A call covered by that review has no `classifier_verdict`, so look at the `REPL` tool's `tool_decision` events that share the call's `request_id`. Several matches leave it undetermined which piece of code made the call.